Svetlana is writing a chat bot that posts to her team's channel whenever a tool credential is added or shelved. Her first draft only says "a credential changed", which helps nobody, since the team has many credential stores across several workspaces.

The Compliance API gives her the identifiers for a useful message. On the Claude API platform those stores are vaults, workspace-scoped containers for the credentials agents use to access external tools. Her bot can poll two activity types:

```http
GET /v1/compliance/activities?activity_types[]=platform_vault_credential_created&activity_types[]=platform_vault_credential_archived
```

Both `platform_vault_credential_created` and `platform_vault_credential_archived` identify the credential with `credential_id` (for example "vcrd_01HX...") and the vault it belongs to with `vault_id` (for example "vlt_01HX..."). A `workspace_id` can appear too, but it is optional and can be null, so the message template should omit the workspace line when it is missing.